A tutoring platform keeps a folder for each student, such as `/memories/students/maya`. While testing, the developer wonders how to respond if a request to edit text points at that folder instead of at a file inside it.

The platform uses the memory tool on the Claude API, which gives Claude persistent files through commands that the application's handler runs. Two of those commands work only on files: `str_replace`, which replaces text, and `insert`, which adds text after a given line. When the `path` of either one is a directory, the handler should return a "file does not exist" error.

Each command has its own recommended wording. For `str_replace` it is `"Error: The path {path} does not exist. Please provide a valid path."`, and for `insert` it is `"Error: The path {path} does not exist"`.